# What has to match for the EFS setup test to pass

**Test setup** is the Claude Console check of an Amazon S3 bucket connected as customer-owned storage for Enterprise Frontier Safeguards (EFS, in beta). It can fail several checks at once: the first message begins "Anthropic could not assume the verify role", and the rest say that a role "must have the setup template's trust policy". Creating the bucket and roles exactly as described doesn't rule this out. The IAM role names are the first thing to inspect. When they aren't fixed names like `anthropic-efs-ingest`, or the bucket has passed before, compare the AWS deployment with the **Connect storage** dialog.

**The location.** The AWS account ID and region that you entered must be the ones you deployed in. Correcting either requires deleting the storage destination and connecting a new one.

**The file.** Setup must have completed with the dialog's file or values. A copy from elsewhere can produce roles under other names, which the test can't find. Recovery takes a new storage destination, a new bucket name and the dialog's own file.

**The command.** Running it exactly as shown is what makes the external ID and role names right. If you changed the organization ID, run the dialog's command again; should Terraform stop because the ID changed, its message tells you what to add. With CloudFormation, a changed `RoleDigest`, or a stack name that differs from the dialog's, calls for inspection instead. Open the successfully deployed stack in the AWS CloudFormation console and read **Created time** (**Stack info** tab) and `BucketName` (**Outputs** tab), which determine the next step.

A message that Anthropic couldn't run the test is a different case: retry in a few minutes, and tell your Anthropic account team if it persists.